# Decision guide: coordinate or reference for pointer actions in the Claude beta browser toolset

Pointer actions in the browser toolset of the Claude beta Messages API are aimed in one of two ways. A coordinate target (`BetaBrowserCoordinateTarget`) is a point in viewport pixels. An element reference, such as "ref_7", identifies an element returned by an earlier `read_page` or `find` result. The kind of target allowed depends on the action.

**Does a line or paragraph need selecting?** Use `triple_click`. It performs a triple left-click, which typically makes that selection, and it can be aimed at a viewport coordinate or at an element by reference. The input type is `BetaBrowserTripleClickInput`, and `BetaBrowserTripleClickConfig` holds the action's config overrides.

**Does the view need to move by wheel notches?** Use `scroll`, and supply a coordinate, because its `target` must be a coordinate target. Choose one of four values for `scroll_direction`: `"up"`, `"down"`, `"left"` or `"right"`. Set `scroll_amount` between 1 and 10 notches, or omit it for the default of 3. A `tab_id` can be added but is not required.

**Does a drag need separate press and release steps?** Use `left_mouse_down` with `left_mouse_up`. The first presses and holds the left button at its `target`, a `BetaBrowserCoordinateTarget`, and takes an optional `tab_id`. The second, described by `BetaBrowserLeftMouseUpInput`, releases the button at a viewport coordinate. As a pair they perform a custom drag.

Of these four actions, `triple_click` is the one that can use an element reference. References are scoped to the tab that produced them and become stale after navigation or a major re-render.